REVIEW.md, the review instructions of the anthropics/anthropic-cli repository where the `ant` CLI is developed, includes a rule about code comments. Reviewers report two kinds of comment as Important, as well as functional bugs. One is a comment that restates the code. The other is a comment that runs past three lines on a symbol that is not public.